**If my PreToolUse hook crashes while a Code Mode script is calling a tool, does Claude Code block the call? I've been relying on that.**

Not by default after version 2.1.329. Before that release, a PreToolUse hook that errored caused the script's tool call to be refused. Claude Code 2.1.329 changed Code Mode, where scripts make the tool calls, so that an erroring PreToolUse hook no longer refuses the call, which matches how such hooks behave outside Code Mode.

When a hook has to refuse the call on failure, add this setting to it:

```json
"onFailure": "block"
```

The setting applies to command hooks, HTTP hooks and MCP tool hooks.